At a small software firm, the only in-house lawyer has never written down who approves unusual contract terms, and a second lawyer joins next month. The cold-start-interview skill in the commercial-legal plugin, part of Anthropic's claude-for-legal GitHub repository, handles this in two ways depending on what exists. An escalation matrix is the record of which issues go to whom for sign-off. When a user shares one, Claude is told to extract the matrix directly, confirm anything ambiguous and skip the escalation questions. When nothing was uploaded, as here, Claude asks the questions and then, at the end of Part 3, offers to write the answers up as a standalone escalation matrix. The document holds the same content Claude just captured, formatted so the lawyer can circulate it, post it on the wiki or hand it to someone new.